A solo agent has a phone full of photos and short walkthrough clips from a new three-bedroom house, and she wants them turned into a video without learning an editing program. Just Listed, a plugin in the Claude marketplace, is built for that job. It makes a real estate listing video from a user's own photos and clips directly in Claude.

The finished video has smooth camera moves, music, a title and the user's agent card. Its voiceover comes from the user: she can supply a recording of her own or provide a script. One condition matters before she publishes anything. Every video that Just Listed makes carries a small "Made with Just Listed" tag, so hers will show it too. To get started, she uses the "Add to Claude" link on the plugin's marketplace listing.